**Q: Do I need special syntax or programming language to write instructions for Claude Code?**

According to Adam Ward, a field marketer on Anthropic's marketing team who describes himself as not technical, plain language is the way to write them. His recommendation is to "Brief Claude the way you'd brief a new colleague and Claude will do the rest." Ward followed this approach when he built a weekly personalized briefing for account executives with Claude Code, and he listed plain-language instructions among his best practices in an August 24, 2026 article, paired with keeping a version history of each instruction document.